Firefox Control, the MCP (Model Context Protocol) server that gives AI assistants access to Mozilla Firefox, requires explicit user consent before it accesses any webpage content. Consent is needed for each domain, so permission given for one domain does not stand in for another. The user grants it through browser-side permissions, meaning permissions handled in the browser.